"Which sites rank in the top 25% for predicted performance based on my specified criteria?" is one question a trial planner can put to Claude. Another asks for a chosen number of top predicted sites within a phase and indication, optionally narrowed by age, eligibility, or the number of study arms. Such questions go through the Site Ranking service of the Medidata connector, which requires an Intelligent Trials/Study Feasibility subscription whose access matches each query.